Step 3 of opening a matter in the internal-investigation skill (employment-legal plugin, Anthropic's claude-for-legal repository) is the sources checklist, a list of interviews and records to gather. Claude is told to generate the checklist that matches the investigation type, present it to the attorney and ask: "Does this fit your matter? Let me know if any items are not applicable (I'll mark them N/A) or if there are additional sources specific to this situation." After presenting it, Claude writes it to `~/.claude/plugins/config/claude-for-legal/employment-legal/investigation-[slug]/sources-checklist.yaml`.